# Questions and Answers: Cleanup and Quick Probes in the Zoom Video SDK Android Runbook

**What is this runbook, and is it mandatory?**
The Video SDK Android 5-Minute Preflight Runbook ships with the partner-built Zoom plugin in Anthropic's `anthropics/knowledge-work-plugins` GitHub repository. It is intended for use before deep debugging of a Zoom Video SDK Android integration. The plugin's skill is entered through `SKILL.md`; the runbook is a recommended operational convention and not a required skill file.

**Where do cleanup and the probes fall in the sequence?**
Cleanup plus upgrade posture is the fifth check. Integration surface, required credentials, lifecycle order and event/state handling come before it, in that order. The quick probes follow it, and the fast decision tree follows the probes.

**What should the app do when a session is over?**
According to the runbook, it should leave or end the session and release helper and client resources. It should remove its listeners as well.

**Why remove the listeners?**
The stated reason is to avoid duplicate callbacks on rejoin.

**What does upgrade posture involve?**
It involves re-checking SDK version compatibility before deployment updates.

**Which probes does the runbook list?**
There are three short tests:

- Token issuance and the join flow succeed once, end-to-end.
- Publish-subscribe operations for audio and video complete with the expected callbacks.
- Leaving and rejoining works with no leaked listener or stream state.

**Which probe relates most directly to cleanup?**
The leave/rejoin probe does. It looks for listener or stream state left over from the earlier session, and the cleanup check calls for removing listeners and releasing resources when that session ends.